**Deciding where a Claude Code instruction belongs**

Some instructions for Claude Code concern a whole team, such as the project's test command, while others are one person's preferences. Claude Code handles the difference with more than one memory file, split by audience. What the team shares goes in the project-level CLAUDE.md, and what serves a single person goes in the user-level CLAUDE.md. Together they make up Claude Code's hierarchy of memory files.